**Q: Is there a call that lists all videos in Zoom Video Management without going channel by channel?**

There is. The Zoom Video Management API offers GET `/video_management/videos`, summarized as "List all videos", with the operation ID `ListAllVideos`. It appears in the Video Management reference of the Zoom plugin for Claude, a partner-built plugin in Anthropic's knowledge-work-plugins repository, and its path takes no channel or playlist ID.

```
GET https://api.zoom.us/v2/video_management/videos
```

It is one of seven operations under the Videos tag. The other six are scoped to a single channel or playlist, such as `ListChannelVideos` and `ListPlaylistVideos`. Check the Zoom API Hub operation page for the exact scopes `ListAllVideos` requires before implementing it.